A sign maker sells to plumbers, law offices, cafés and a physiotherapy clinic, and she queues all her emails on Monday morning because that is when she has time.

The outreach-composer skill in Anthropic's Small Business plugin recommends sending when the recipient reads, not when it is convenient to queue. Its best windows depend on the audience:

| Audience | Best window |
|---|---|
| Trades and field services | 6–8 am, or after 5 pm |
| Office and professional services | 8–10 am Tue–Thu |
| Retail and hospitality | Mid-morning, avoid weekends entirely |
| Healthcare practices | Early morning before clinic opens |

Her plumbers fall in the first row, the law offices in the second, the cafés in the third and the clinic in the fourth. Her current habit should also change: the skill advises avoiding Monday morning and Friday afternoon for every audience, because neither gets read.